For one afternoon of testing, Tomasz wants a Claude Desktop test machine at his publishing house to stop pulling settings from the company's configuration endpoint. His habit has been to delete the address and paste it back later from a note.

Claude Desktop has a switch for this. The endpoint is a bootstrap server, an HTTPS service that returns per-user configuration, and `bootstrapEnabled` controls whether the app fetches and applies settings from the bootstrap config URL at launch. The key is a boolean, defaults to `true`, and has been available since version 1.10628.0. Turning it off keeps the URL saved but skips the fetch:

```json
{"bootstrapEnabled": false}
```

Tomasz sets it in an MDM profile or the local configuration file, because Claude Desktop ignores this key in a bootstrap server's response.